A draft change plan for a tram operator's lost-property agent begins with "shut down, edit the live config, install." The deployment has a few nonstandard pieces, and a reviewer questions the order.

The reviewer is right. Particular Kubernetes, Docker Compose, database, sign-in and network setups of self-hosted Claude Managed Agents need extra work at upgrade time, and two defaults govern it. The work is done while the old release is still running. Settings are changed only in the new release's files. A specific case can state otherwise, so each applicable case gets checked for its own exception. Timing can matter a lot: on Kubernetes, upgrading from 0.16.0 or earlier can permanently delete the `/workspace` volumes of sessions that were deleted or lost in a restore, so their files are copied out before the upgrade.